An entry of type `compaction` inside `usage.iterations` reports the tokens of a summarization call in Anthropic's sample response for on-demand compaction (Claude API beta, header `compact-2026-09-04`). In that sample, from `claude-opus-5-6`, the entry shows 144 input tokens and 276 output tokens, while the top-level `input_tokens` and `output_tokens` both read 0.

```json
"usage": {
  "input_tokens": 0,
  "output_tokens": 0,
  "iterations": [{ "type": "compaction", "input_tokens": 144, "output_tokens": 276 }]
}
```